**What fields do I loop over for a week of workspace usage in the Anthropic Python SDK?**

*Building a small chart: one bar per day, first week of September 2026, a single workspace. Which call, and what do the rows look like?*

Call the Usage and Cost Analytics API through `client.beta.organization.analytics.usage.list`, in the Python SDK's `beta` namespace. Set `time_bucket_width="1d"` for daily buckets, filter with `workspace_ids`, and group by `workspace_id`:

```python
client = anthropic.Anthropic()

rows = client.beta.organization.analytics.usage.list(
    starting_at="2026-09-01T00:00:00Z",
    ending_at="2026-09-08T00:00:00Z",
    time_bucket_width="1d",
    workspace_ids=["wrkspc_01JwQvzr7rXLA5AGx3HKfFUJ"],
    group_by=["workspace_id"],
)

for row in rows:
    print(f"{row.starting_at} {row.group.workspace_id}: {row.usage.total_tokens}")
```

Iterate over `rows` directly. For the chart, label each bar with `row.starting_at` and size it with `row.usage.total_tokens`. The workspace ID sits one level down, at `row.group.workspace_id`.